**Q: If a platform call errors out on a field, alts-brief should mark that field "not available", shouldn't it?**

No. In the alts-brief skill of Anthropic's Claude for Financial Advisors plugin, an error is not an answer about a field, since it says nothing about whether the platform holds it. A field kept from a read by an error is marked "— pending [source]", in an `OK` read as in a `PARTIAL` one, and the line under the table quotes the error in the platform's own words. That rule covers only fields no answer addressed. A field that a source already answered without stays "not available" even if a later follow-up call errors or is refused, so no field gets both markers.